Builds keep failing in Priya's Claude Code cloud sessions because her project pulls from a company package registry and calls several internal services. Her workaround has been to open the environment to the whole internet, which is more than the project needs.

She can name just those hosts. In the cloud environment's dialog, she selects **Limited** in the **Network access** selector, then lists one domain per line in the **Allowed domains** field:

```text
api.example.com
*.internal.example.com
registry.example.com
```

A leading `*.` matches every subdomain, so the second line covers all her services under `internal.example.com`. This is the way to reach domains outside the default allowlist, the built-in set of package registries, GitHub, and cloud SDKs. In a shared environment, an Owner makes the change from the **Cloud environments** page in admin settings. Organizations with the unified HIPAA configuration applied follow a different procedure, in which an Owner allows the domains.